In a language-learning app, Claude builds flashcards by calling a card-creation function over a stream. One learner's session log shows a card whose text breaks off midway, with nothing after it, and the developer is deciding whether to patch the fragment and keep it in the conversation.

With strict tool use on the Claude API (`strict: true`, which makes tool inputs follow your JSON Schema), a streamed call can end unfinished after part of it has reached you. You can recognize this by three signs: the `tool_use` block never receives its closing `content_block_stop` event, its input is cut short, and no further block comes after it. Leave that open block out of the next request to `claude-opus-5-6`. Don't create the card either, since calls should run only when the stream ends with `message_stop` and stop reason `tool_use`.